**AWS sign-in for Claude Desktop on 3P**

AWS sign-in is an authentication method for Claude Desktop on 3P with Claude Platform on AWS. People sign in through the organization's IAM Identity Center, and each request is signed with their own AWS credentials, so no key is shared. To prepare it, an admin creates a permission set with an inline policy in the IAM Identity Center console. The admin then assigns that permission set, along with the people who need access, to the AWS account that has the Claude Platform on AWS workspace.